`checkOpenAccess` is the open-access check in Scholar Sidekick, an MCP plugin for scholarly citations listed in the Claude marketplace. For a single citation, it returns the work's open-access (OA) status along with the best legal URL for it, either a landing page or a PDF. The tool draws this information from Unpaywall.